Mariana has just joined a retail company as its second data engineer, and all of the company's data lives on Google Cloud. Her coding agent helps with general programming, but she wonders whether something exists that was built for her particular kind of work.

The Claude marketplace on claude.com lists a plugin aimed at people in her position, called Data Agent Kit Starter Pack. It supplies a specialized suite of skills, and its stated audience is data engineers and database practitioners who work on Google Cloud. Mariana fits on both counts, by role and by cloud platform.

She can find the listing at https://claude.com/marketplace/plugins/data-agent-kit-starter-pack. That page describes the skills, offers an install option, and links to the plugin's source so she can look at it before installing.